**Tagged a plugin release, but members received nothing**

A team that marks releases in Git may label a commit and expect the new plugin version to show up for members in claude.ai chat and Cowork. For a plugin rolled out through claude.ai organization settings on a Team or Enterprise plan, that step alone delivers nothing. The fix is to put the new version on the repository's default branch and have the marketplace sync, because the default branch is what gets read. Organization sync ignores Git tags.